On Claude Opus 4.1, the request parameters `temperature` and `top_p` were mutually exclusive. A Claude API request to this model could specify `temperature`, or it could specify `top_p`, the nucleus sampling parameter, but it could not specify both. Anthropic stated the rule when it launched Claude Opus 4.1 on August 5, 2025. The model was an incremental update to Claude Opus 4 with enhanced capabilities and performance improvements.